**New to Vercel here. What's in the `vercel.json` for the managed-agents Vercel sandbox demo, and why does the function need it?**

The `vercel.json` in the Vercel self-hosted sandbox quickstart (anthropics/claude-quickstarts, `managed-agents/self-hosted-sandboxes/vercel`) does two things. It sets `maxDuration: 60` for the webhook function, `api/webhook.ts`. It also uses `includeFiles` so that the runner source ships along with the function. That second setting matters because of how the quickstart works: for each session it claims, the function creates a Vercel Sandbox, uploads `runner/runner.mjs` into it, and starts that script detached, so the function has to have the runner source with it when deployed.